**Tool-result clearing is the cheapest primitive**

Tool-result clearing is the least expensive of three context-engineering primitives with first-party support in the Claude API, the other two being compaction and memory. It has no inference cost, because it is a mechanical edit to the message list: old `tool_result` blocks are replaced with a short placeholder. Compaction, by contrast, relies on a model-generated summary of the conversation, and memory has the agent write notes to persistent external storage.